Keiko is automating release checks for a mobile app's backend. Her script knows the pull request's latest commit, but to read what Claude found, it needs the numeric identifier of the review's check run.

Code Review, the managed service that has Claude review GitHub pull requests, reports through a check run named `Claude Code Review`. The GitHub CLI can list every check run on a commit along with its ID:

```bash
gh api repos/OWNER/REPO/commits/<commit-sha>/check-runs --jq '.check_runs[] | {id, name}'
```

Keiko replaces `OWNER` and `REPO` with the repository's owner and name, and `<commit-sha>` with the pull request's head commit. She then takes the `id` of the entry named `Claude Code Review`. If that commit has had more than one such run, for example after someone clicked **Re-run**, GitHub lists only the newest one.